"Close job" and "Remove job" buttons in a moving company's quoting tool should be disabled while the agent is still working. The developer currently guesses from a timer that assumes every quote takes two minutes.

The real state is one call away in Claude Managed Agents (beta). Each quote is a session, and retrieving it in the Python SDK returns an object with a `.status`:

```python
retrieved = client.beta.sessions.retrieve(session.id)
print(f"Status: {retrieved.status}")
```

A status of `running` means the agent is actively executing, and such a session can be neither archived nor deleted. To proceed, send a `user.interrupt` event by itself and wait for `idle`. Even at `idle`, either operation might return a 400 error if a workflow run is still open, so the buttons need error handling as well as the status check.